Claude Code's `/claude-api prompt-audit` command, which reads a project's prompts and request code, can flag rules that conflict with each other. Its example run on a support-desk prompt reported two live contradictions:

```text
2. The prompt contains two live contradictions. Line 15 says confirm before
   every refund, line 17 says process every eligible refund immediately.
   Line 19 asks for a complete recap *and* a three-sentence maximum.
```

One conflict concerned how refunds are handled, and the other concerned how long the recap should be.